# Questions and answers: what agent-loop changes measured on Claude models

These figures come from the Claude Cookbook's latency optimization runs (November 2026). Latency shifts with service conditions, so they may not replicate.

**How much did parallel subagents save?**
Opus 5.5 had to decide an insurance claim after three independent lookups, with all requests at low effort. Handling the questions one turn at a time in its own conversation took 9.5 seconds in total. Delegating them to three Haiku 5.5 subagents, each a separate Messages API request, took 5.7 seconds, a ratio of ×0.60.

**Did accuracy drop?**
No. Both setups got five of five decisions right.

**Was every step faster?**
The lookups were: 1.5 seconds against 6.8, thanks to parallel execution on a faster model. The final decision by Opus 5.5 took longer, 4.2 seconds with subagents against 3.1 without.

**What if the subagents share one long document?**
Launching them simultaneously leaves each reading it uncached, because the prompt cache entry isn't ready until the first response begins. Pre-warm that context, or start one subagent and release the others when its reply begins to stream.

**What did prefetching and bigger pages achieve?**
Prefetching runs a predictable first tool call in code and puts the result in the first user turn. Bigger pages returns more rows per lookup. On Opus 5.5 at medium effort, prefetching lowered calls per task from 3.5 to 2.4 and median (p50) latency by 13%. Bigger pages lowered calls from 3.5 to 3.3 and p50 by 10%.

**Did those two help the slowest tasks?**
Not significantly. Neither moved 90th-percentile (p90) latency or accuracy by a significant amount.